Teams whose product design system is already written as React components can have Claude read the tokens and components straight from the code. This route suits product design systems in code best, and it produces a Claude design system, a beta feature of the Pro, Max, Team, and Enterprise plans that an Enterprise owner must enable first. The tool for it is a command in Claude Code:

```
/design-sync
```